**The band above the Claude Code prompt: one row per mod**

The band is the area above the prompt where Claude Code mods draw, and from v2.1.323 each mod that draws there gets its own row. When another mod's row shows and yours is missing, check three causes. The tree that your `ui.render` hook returned may not validate. The rows taken together may exceed a limit, since they share one tree's limits. Or another mod may be hiding your row or drawing over it. Releases before v2.1.323 had all mods share one drawing instead.